A treasury operations lead suspects that what the blockchain shows for her wallets no longer matches what the accounting records say, and she wants to know whether the mismatch shows in the opening or the closing figures. The Historical Token Reconciliation tab of the TRES Finance Ledger Reconciliation report has two columns for this, Check Open (T) and Check Close (T). A non-zero value in either means the on-chain balance differs from the book balance, a difference called drift. The playbook of `tres-report-analyzer`, a skill in the TRES Finance plugin for Claude Code, tells Claude to report how many assets have open drift versus close drift, along with the largest drift amounts. The Historical Fiat Reconciliation tab is analyzed the same way in fiat terms.